**Coding practices for the UI State and Components System**

Component naming, error handling and logging each have a recommended practice in the UI State and Components System of the email agent demo (anthropics/claude-agent-sdk-demos, TypeScript). Component IDs, the keys under which React components are registered, should be descriptive and unique, as `task_board` is. State operations should always be wrapped in try-catch. For debugging, use `context.log()`.

```typescript
try {
  await context.uiState.set(stateId, newState);
} catch (error) {
  // handle the failure here
}
```